A science news site drafts article summaries with Claude Opus 5.6. Now and then a request is declined by a safety classifier, and an editor reruns it by hand on an older Claude model. The site's developer wants that second attempt to happen without a person in the loop.

Server-side fallback does this: it can retry a refused request on another model. For a refusal on Claude Opus 5.6, the retry can run on Claude Opus 5.5, Claude Opus 5, or Claude Opus 4.8. The developer can set `fallbacks: "default"`, where the refusal's category determines the model, or name the fallback models.

The feature is in beta and works only on the platforms that support it. Not every refusal gets retried, so the site still needs handling for `stop_reason: "refusal"`.